When something in an RPG Maker game fails to happen and its maker wants the reason, oasis-b's Living World Kit Lite for RPG Maker plugin for Claude offers a way to follow the quest, item, variable or switch involved across the entire game. The slash command for this game-wide search is called `/trace`.